The `anthropic-version` header is accepted by the Claude API's Delete Invite endpoint, `DELETE /v1/organizations/invites/{invite_id}`, which deletes a pending organization invite. The header holds a string and is optional on this endpoint. Anthropic's example request for the call does include it, with the value `2026-10-21`, written as this curl option:

```bash
-H 'anthropic-version: 2026-10-21'
```